`$.state` holds new read-only values for mods as of Claude Code 2.1.333. Mods are plugin code that extends Claude Code through `$` calls, and they find these values under `plugin: "engine"`. The values cover the permission mode and rules, the MCP servers, terminal focus and the loaded plugins. A mod can read each of them but cannot write to them.